**Keeping saved logins readable in Claude Desktop**

Hiding saved logins from sandboxed commands was paused in Claude Desktop when Claude Code 2.1.341 shipped on December 9, 2026. The pause did not cover setups with telemetry off, or third-party providers on which the sandbox is turned on by Claude Code's own settings. To keep access, the instruction for Desktop admins was a managed setting: `sandbox.credentials.preset` with the value `"none"`. It came with a caution that the sandbox gets turned off by any setting there unless `parentSettingsBehavior: "merge"` is in place.